Comparing several models on the same subtitle-checking agent is the week's goal for a developer at a film festival. He needs exact model names for his comparison spreadsheet.

These models are supported for building Claude Managed Agents in the Claude Console agent builder, which is in beta on every model:

- Fable: `claude-fable-5-2`, `claude-fable-5-1`, `claude-fable-5`
- Mythos: `claude-mythos-5-2`, `claude-mythos-5-1`, `claude-mythos-5`, `claude-mythos-preview`
- Opus: `claude-opus-5-6`, `claude-opus-5-5`, `claude-opus-5`, `claude-opus-4-8`, `claude-opus-4-7`, `claude-opus-4-6`, `claude-opus-4-5-20251101`
- Sonnet: `claude-sonnet-5-6`, `claude-sonnet-5-5`, `claude-sonnet-5`, `claude-sonnet-4-6`
- Haiku: `claude-haiku-5-5`, `claude-haiku-4-5-20251001`

That makes twenty candidates. Two names carry date suffixes, `claude-haiku-4-5-20251001` and `claude-opus-4-5-20251101`, and belong in the spreadsheet in full. To compare, he picks a model in the builder and runs a test session in Console's inline session runner.